**Does the new Compose project sit idle until I stop the old MCP tunnel project?**

*I've done blue-green deploys for years, so I assumed the second project in a no-gap change to our Claude Enterprise tunnel is a standby that gets no real traffic until I cut over.*

That assumption is wrong here. As soon as the new project's tunnel client connects, a member's call can go to either Compose project, old or new. The new project is therefore live while you are still testing it.

This also explains how the test step works. Since a given call may be handled by the first project, you keep making tool calls from Claude until the new project's `mcp-proxy` log shows `request completed` with status `200` or `202`.